The centralized management console for Claude, at admin.claude.com and in beta as of November 5, 2026, can be used to create Compliance API keys that read data across organizations. One condition applies: the parent organization, which represents the company across its Claude Enterprise and Claude Platform organizations, must include at least one Claude Enterprise organization for these keys to be available.